# How to Set Up Component View in the Zoom Meeting SDK

Component View is the web option of the Zoom Meeting SDK that places a meeting inside a chosen DOM element. These steps follow the Embed Meetings guide in the Zoom plugin for Claude, part of Anthropic's knowledge-work-plugins repository.

**1. Import and create a client.** Bring in `ZoomMtgEmbedded` from `@zoom/meetingsdk/embedded` and call `createClient()`.

**2. Initialize.** Pass `client.init()` the host element as `zoomAppRoot` and set `language`. An optional `customize` object, used in the guide's fuller example, shapes the UI.

**3. Choose the meeting details to show.** `customize.meetingInfo` is an array of items to display. The guide's example lists nine, shown below, and an empty array `[]` hides the meeting info.

**4. Add toolbar buttons.** Each object in `customize.toolbar.buttons` has `text`, `className` and an `onClick` handler.

**5. Join.** The guide's quick start passes `client.join()` four values: `sdkKey`, `signature`, `meetingNumber` and `userName`. Its fuller example adds `password` and `userEmail`.

```javascript
import ZoomMtgEmbedded from '@zoom/meetingsdk/embedded';

const client = ZoomMtgEmbedded.createClient();

await client.init({
  zoomAppRoot: document.getElementById('meetingSDKElement'),
  language: 'en-US',
  customize: {
    meetingInfo: ['topic', 'host', 'mn', 'pwd', 'telPwd', 'invite', 'participant', 'dc', 'enctype'],
    toolbar: {
      buttons: [
        { text: 'Custom', className: 'CustomButton', onClick: () => console.log('Custom clicked') }
      ]
    }
  }
});

await client.join({
  sdkKey: SDK_KEY,
  signature: signature,
  meetingNumber: '123456789',
  password: 'password',
  userName: 'John Doe',
  userEmail: 'john@example.com'
});
```

Here the meeting appears in the element whose id is `meetingSDKElement`, and clicking the added button logs "Custom clicked" to the console.